**We batch all tool results into one `user` message, as the Claude API expects. With async tools, must that message hold the final output of a long report-generation job?**

No. When Claude makes several tool calls in one response, the results still go back together in a single `user` message. With async tools, though, the slow call's result in that message is a running result, which stands in for work that hasn't finished. The call's outcome follows in a later message. Suppose Claude requested a quick database search and a lengthy report at the same time: the single `user` message carries the search result plus a running result for the report, and the finished report arrives in a later message.